`CMA_INFERENCE__GATEWAY__FORMAT` is the environment variable for `inference.gateway.format`, a setting of the self-hosted Claude Managed Agents server. Its value names the request format accepted by the model gateway, the service that the server sends model calls to under `inference.provider: gateway`. Three values exist: `bedrock-invoke`, `anthropic-messages`, and `vertex-raw-predict`. The setting is required with that provider and has no default.

```yaml
inference:
  provider: gateway
  gateway:
    format: bedrock-invoke
```